A logistics team's agent calls a parcel carrier's API, and the developer has been pasting the carrier's key into the agent's instructions. She wants the key stored properly and usable only against that carrier.

Claude Managed Agents (beta) recommends keeping credentials in vaults. For each environment variable credential, two settings narrow its use. Set `injection_location` to request headers only; the field is `injectionLocation` in the Java and PHP SDKs and `InjectionLocation` in C# and Go. Then set the credential's own `networking` (`Networking` in C# and Go) to `limited`, listing only the hosts that the key is for, which here means the carrier's API host.

One condition applies: environment variable credentials are not available with self-hosted sandboxes, so this setup needs a cloud environment.